**We're on Infor M3, not NetSuite. How does Claude for Manufacturing onboarding scope things there?**

It gathers the same answers in M3's terms. Each call in the table in `shared/erp-connectors.md` is checked once with a narrow filter and marked "answers", "empty" or "fails". A "Record does not exist" response counts as empty, while a failing call is reported with its error and marked "not checked". Company and division come from `MNS150MI_GetUserData_CurrentUser`. Onboarding then asks which facilities and warehouses are this plant, proposing the user's defaults without assuming them, and which items are its parts. Production work orders are recorded as "ERP" when `PMS100MI_SearchMO` returns the facility's manufacturing orders, and as "MES only" otherwise.